**Decision Guide: Which Zoom MCP Tool Reaches Meeting Material?**

Three tools on the main Zoom MCP (Model Context Protocol) server touch recordings. The tool reference in the Zoom plugin of the anthropics/knowledge-work-plugins repository describes them as follows.

**If the request is about a person's cloud recordings,** use `recordings_list`, whose scope (permission) is `cloud_recording:read:list_user_recordings`. It requires `userId`, and `me` is commonly accepted with user OAuth. The optional parameters are `from`, `to`, the integer meeting number `meeting_id`, the boolean `trash` for including trashed recordings, `trash_type`, `mc`, `page_size` and `next_page_token`. Pages default to 30 results and can go up to 300.

**If the request spans several kinds of material from one meeting,** use `get_meeting_assets` under `meeting:read:assets`. This read-only hub retrieves the summary, recording, whiteboards, Zoom Docs and related artifacts. Its required string `meetingId` may be a numeric meeting number or a UUID, with the UUID preferred when available, and UUID-style values containing `/` or `//` may need double encoding. When the meeting comes from search results, the tool's description strongly prefers that the user select it explicitly.

**If the request concerns the contents or playback of one meeting's recording,** use `get_recording_resource` under `cloud_recording:read:content`. Transcript timelines, summaries, next steps and play URLs are among the resource families in its output. Here the required `meetingId` is a meeting UUID or a recording-capable identifier. The optional parameters are `types`, `clip_num`, `play_time`, `raw_passcode` for a plaintext recording passcode and `encode_passcode` for an encoded one.

The meeting parameter is spelled differently across the three: `recordings_list` has the optional integer `meeting_id`, while the other two require the string `meetingId`.